Hassan, a backend developer, picked a specific Google Cloud region when he set up Claude Code, and now his sessions are interrupted by 429 errors.

When Claude Code on Google Cloud's Agent Platform (the Google managed service, formerly Vertex AI) returns a 429 on a regional endpoint, there are two models to check. He makes sure that the primary model is supported in his region, and that the small, fast model is supported there too. Confirming only the primary model isn't enough.

He can also consider switching to the region `global` for better availability. To change it, he runs `/setup-vertex`, which reopens the wizard. In a setup that uses environment variables, he sets this in the shell where `claude` starts:

```bash
export CLOUD_ML_REGION=global
```

After any change of region, he verifies that his models are available in the new location.